**Finding out whether an interrupted turn can be continued**

A Claude API response can end early at `max_tokens`, at the server timeout, on `pause_turn` or with a refusal. By default no continuation token comes back. To have the response report in `stop_details.resumption` whether a token continues the turn, and to have unfinished blocks left out of `content`, set the beta `resumption` parameter to `{"type": "enabled"}` in place of its default `{"type": "disabled"}`. When the stop was a refusal, the token is meant for a different model from the one that refused.